`inference_headers`, `disabled_features` and `available_models` each apply a single value across the whole organization when set in the Claude Office add-in manifest. Per-user values for them belong in the bootstrap endpoint, an HTTPS endpoint the organization hosts, from which the add-in fetches per-user JSON at startup. In bootstrap, `disabled_features` is written as a JSON array. Anthropic's Entra app does not carry `disabled_features` as an extension attribute.